**The attempt as the unit of billing in server-side fallback**

When a Claude model refuses a request, server-side fallback lets the API retry that request on another model and send back a single response. The feature is in beta, uses the header `server-side-fallback-2026-07-01`, and is offered on the Claude API and on Claude Models on Google Cloud (Anthropic managed). Ten models support it: `claude-fable-5-2`, `claude-fable-5-1`, `claude-fable-5`, `claude-mythos-5-2`, `claude-mythos-5-1`, `claude-opus-5-6`, `claude-opus-5-5`, `claude-opus-5`, `claude-sonnet-5-6` and `claude-sonnet-5-5`.

One response can hide several tries. Each try by one model is called an attempt, and billing works attempt by attempt. The fallback mechanism itself adds no fee. An attempt that is billed is priced at the rates of the model that ran it, so one request may combine two models' prices.

Whether an attempt is billed depends on how it ended. An attempt that answered the request is billed. One that began writing and then declined is billed too. An attempt that declined before producing any output is billed only when its refusal falls in one of the billed categories. No charge applies to an attempt that couldn't start, or to one that sticky routing skipped. Sticky routing passes over the first model on later turns of a conversation when those requests keep the `fallbacks` field.

The partway case deserves care. A non-streaming response omits the text that the first model wrote before it declined, yet that text is still billed. Suppose `claude-opus-5-6` writes part of a reply, declines, and a fallback model then answers. The request is charged for the first attempt, including the omitted text, at `claude-opus-5-6` prices, and for the second attempt at the fallback model's prices.